**Design note: budgeting for the expensive tail of a Claude workload**

The tail of a workload is its small set of hardest tasks, and on the Claude Platform it dominates spend for two separate reasons.

The first is failure. When a cheaper model gets a task wrong, the tokens of that attempt are billed, the retry is billed, and the error may cost more downstream. Those failed tasks determine the total, which is why models should be compared on the hardest tenth of tasks and not on the median one.

The second applies even when every task succeeds: hard tasks simply consume more. In a run of 20 WideSearch problems, the two most expensive accounted for 43% of the spend, while the cheapest ten together made up 10%.

This uneven shape is the reason multimodel strategies exist. These architectures use a second model so that frontier intelligence is applied to the tail while the remaining tasks avoid frontier rates.

Choosing among models also means knowing what each one suits. Claude Haiku 5.5 suits work that is high-volume and latency-sensitive, provided the outputs can be checked. Running at its default effort of `medium`, it scored 85% on GPQA Diamond against 91% for both Claude Sonnet 5.5 and Claude Opus 5.5. Per correct answer it cost about a tenth of Sonnet 5.5 and about a twentieth of Opus 5.5. At the frontier end of the lineup is Claude Fable 5.2. It is among the models with data retention requirements, so those requirements must be checked before anyone tries it.